Opus 5.6 (`claude-opus-5-6`) is the suggested replacement for each Claude Opus 4.x model that is retired or deprecated. Two are retired and no longer available: Claude Opus 4, also called Opus 4.0, and Claude Opus 4.1. A third, Claude Opus 4.5 (`claude-opus-4-5`), is deprecated and retires on 2027-01-22. These statuses hold on the Claude API, Claude Platform on AWS, Claude Models on Google Cloud (Anthropic managed) and Microsoft Foundry; Amazon Bedrock and Claude Models on Google Cloud (Google managed) follow their own schedules.